Marta runs IT for a small design agency and sent an organization invitation to a freelancer whose contract fell through the next morning. The freelancer has not accepted yet, and Marta wants the offer withdrawn before that happens.

The Claude API has an endpoint for this, called Delete Invite. It removes an invite to an organization that is still pending. Marta sends a request with the HTTP method `DELETE` to this path, putting the invitation's ID in place of the placeholder:

```
DELETE /v1/organizations/invites/{invite_id}
```

The full URL starts with `https://api.anthropic.com`. The endpoint is meant for pending invites, which matches her case, since the freelancer never accepted. When the call succeeds, the API answers with HTTP 200 and an object whose `type` is `"invite_deleted"`.